**`ctrl+x y` and `ctrl+x o` after an auto mode block**

`ctrl+x y` and `ctrl+x o` are Claude Code terminal shortcuts for answering a prompt added in version 2.1.347 (December 14, 2026). The prompt offers to allow an action that auto mode blocked, and it appears when Claude stops without carrying that action out. For a command in the terminal, the two keys work as follows:

```
ctrl+x y   always allow the command
ctrl+x o   allow the command once
```